**We're about to move to the HIPAA-ready Enterprise plan. Do our Inference hooks file checks carry over?**

They don't. An organization that moves to a HIPAA-ready Enterprise plan loses its Inference hooks file checks (beta), and the settings page shows no notice of it, so account for the loss before the move.

Organizations on that plan, and a few other organization types, have two restrictions. They can't use the file settings, such as **Check files** and **Send file content**, which don't show for them. They also can't turn off **Check prompts and tool calls**, the switch that sends each prompt to the AI security server for an allow or deny verdict.